Counterparty-facing redlines and stakeholder summaries forwarded outside legal should lose the marking that Anthropic's commercial-legal plugin otherwise puts atop each analysis, memo, review and assessment. Users are also told to confirm the right marking for their jurisdiction and matter. Role decides the wording. Non-lawyers get `RESEARCH NOTES — NOT LEGAL ADVICE — REVIEW WITH A LICENSED ATTORNEY, SOLICITOR, BARRISTER, OR OTHER AUTHORISED LEGAL PROFESSIONAL IN YOUR JURISDICTION BEFORE ACTING`, while lawyers get `PRIVILEGED & CONFIDENTIAL — ATTORNEY WORK PRODUCT — PREPARED AT THE DIRECTION OF COUNSEL`. The practice profile calls this the work-product header.